**The finding and the cause: two halves of the Claude for Manufacturing quality chain compared**

The `inspection-to-capa` skill chains two other skills of the Claude for Manufacturing plugin. `ncr-writeup` handles the nonconformance report (NCR) and the history search, and `root-cause-capa` handles the analysis through to the 8D corrective-action report. Each half has its own ways of producing an answer that looks cleaner than the evidence allows, and the skill gives Claude rules against them.

| Half | Situation | What the skill tells Claude to do | What it rules out |
|---|---|---|---|
| Finding | Traceability is incomplete | Widen the suspect scope and give the reason | Narrowing it to improve the number |
| Finding | No prior history exists | State that none exists | Treating absence of recurrence as evidence of a one-off |
| Cause | The sensor export is unavailable or misses the event window | State the gap | Reasoning from adjacent data as if it were the event |
| Cause | Two candidates have equal support | Present both | Dropping one of them |

On the last row the skill's wording is direct: "A stated tie is a real finding, and it names the test that would settle it."

The halves also differ in which measures count for the chain. CAPA (corrective and preventive action) closure time and first-pass yield are the chain's metrics, and both belong to `root-cause-capa`. On the other side, `ncr-writeup` moves nonconformance closure time and escape response time during a run, yet the chain does not claim them, because its name refers to the corrective-action loop.